It's the night before a demo, and Mireille submits a task at claude.ai/code. Nothing gets past provisioning, and a second try ends with `Session creation failed`. She starts rewording her prompt, thinking that she asked for something wrong.

Either symptom, the error or the stall at provisioning, means that Claude Code could not allocate a VM for the new cloud session. Mireille has three things to try:

- Look at status.claude.com for an incident affecting cloud sessions.
- Wait a minute and retry, since capacity is provisioned on demand.
- Confirm that her GitHub connection can reach the repository she selected, following the same steps as when no repositories appear after connecting GitHub.